**The session ended, and my `kubectl` lookup finds no sandbox for it. So nothing from it is running on our self-hosted Claude Managed Agents cluster anymore?**

That conclusion isn't safe. On Kubernetes, the dispatcher, the component that starts sandboxes, deletes a session's sandbox a few minutes after the session ends. This explains the empty lookup, but the pod may linger in `Terminating`, and during that time its code can go on executing for as long as 6 minutes on a `Ready` node.

Sending a second delete isn't a dependable way to shorten that. Adding `--force` is worse, as it merely hides the pod. Instead, find the session's `Terminating` pod and end the processes inside it.